**Overnight, every new event began failing in `axt-verify` with inclusion proofs that don't match the root hash. Exit `1`. Escalate now?**

Rule out one cause first: your release may not rebuild the newest leaf version (the entry format) that your Access Transparency transparency log (in beta) writes. That check applies when all new events fail because their inclusion proofs don't reproduce the signed root hash.

If that isn't the explanation, and for any other status `1`, you have a verification failure. Treat it as a security finding rather than a transient error: preserve the state file and the output, and report it to your Anthropic account representative or Anthropic support.

By contrast, `0` means nothing failed. Not-logged events, and pending events in `run`, are reported without failing.